**Python SDK, Claude API: code for stopping a long task at about 3M tokens using compaction?**

Use threshold compaction (beta), which summarizes older context at a token trigger. Pause at each compaction, count it, and request a wrap-up when count times trigger reaches the budget. With these constants, that is the 30th compaction. Repeat the request-and-check part in your agent loop.

```python
import anthropic

client = anthropic.Anthropic()
messages = [{"role": "user", "content": "Help me build a website"}]
TRIGGER_THRESHOLD = 100_000
TOTAL_TOKEN_BUDGET = 3_000_000
n_compactions = 0

response = client.beta.messages.create(
    betas=["compact-2026-01-12"],
    model="claude-opus-5-6",
    max_tokens=16000,
    messages=messages,
    context_management={
        "edits": [
            {
                "type": "compact_20260112",
                "trigger": {"type": "input_tokens", "value": TRIGGER_THRESHOLD},
                "pause_after_compaction": True,
            }
        ]
    },
)

if response.stop_reason == "compaction":
    n_compactions += 1
    messages.append({"role": "assistant", "content": response.content})
    if n_compactions * TRIGGER_THRESHOLD >= TOTAL_TOKEN_BUDGET:
        messages.append(
            {
                "role": "user",
                "content": "Please wrap up your current work and summarize the final state.",
            }
        )
```

The `compaction` stop reason signals the pause, and the appended user message delivers the wrap-up request.